**Self-Test: Models and Benchmarks for Claude Customer Support Chat**

**1. True or false: long, multistep support conversations that need deep reasoning are beyond Claude Opus 5.6.**
False. Claude Opus 5.6 suits even the most complex customer support scenarios, and those conversations are exactly what that description covers.

**2. A chatbot on Claude Haiku 5.5 holds brief chats and makes short tool calls. Which effort level gives the quickest replies?**
The answer is `low`. Effort is a setting that can be lowered for faster replies. Claude Haiku 5.5 is fastest at `low`, a level that fits chat and short tool tasks.

**3. Out of 500 conversations, reviewers find 200 in which additional information could have helped the customer. The chatbot offered a relevant link in 150 of those. Is the citation target met?**
No. Citation provision relevance tracks the frequency and relevance of links or sources, and its target is 80 percent of the interactions where more information could be beneficial. The denominator is 200, so the result is 75 percent, and 160 relevant links were needed.

**4. A team measures customer sentiment once, at the close of each chat. What is missing?**
The opening measurement is missing. Sentiment maintenance uses sentiment analysis tools at both the beginning and the end of a conversation, and the aim is maintained or improved sentiment in 90 percent of interactions.

**5. The chatbot's customer satisfaction score (CSAT) is 3.7 out of 5. How does that compare with the goal, and where does the number usually come from?**
It falls short of the goal of 4 out of 5 or higher. CSAT is usually gathered through surveys after the interaction.